Noor manages Claude Code for a company where everyone shares a common set of plugin catalogs, and the mobile team wants one extra catalog of its own. She expects to retype the whole shared set into the mobile team's configuration and keep both copies in sync.

Her expectation matches how most fields in the Enterprise Admin Console work. For most console fields, the value in a group's policy replaces the organization-wide value for that group.

**Plugin marketplaces**, on the **Plugins** page, offers another option. A policy can instead add marketplaces to the organization-wide list for its group, so Noor can add only the mobile team's marketplace in that group's policy. In Claude Code, `/plugin` lists the organization's marketplaces as `offered by your organization`. It skips some, such as ones that need a helper script or that set a level for each plugin.